**I work at a legal aid clinic. Is it true that the Claude for Legal company profile only has options for law firms and in-house teams?**

No, there is an option that fits a clinic. The Company Profile template, the form of organization facts shared by all of Anthropic's Claude for Legal plugins, begins with a practice setting field that offers four choices:

```
**Practice setting:** [Solo/small firm | Midsize/large firm | In-house | Government/legal aid/clinic]
```

Two of the four are for firms, split by size into solo/small and midsize/large. The third is for in-house legal teams. The fourth groups government, legal aid and clinic work together, and that is the one a legal aid clinic would choose.